**After a `503`, the feed may be silent**

When a project tag request to the Claude Admin API (beta) answers with a `503` error yet still applies the change, the Compliance API Activity Feed might hold no record of it. In other cases, a request that changes something yields a single activity there. Tags set or removed on a project show up with the `type` `claude_project_tags_updated`, and a value added to a tag key's list shows up as `claude_project_tag_key_values_updated`.